**Q: When I run `claude --cloud`, which environment does the session end up in? Can I set a default?**

Yes. Claude Code has a setting for this, `remote.defaultEnvironmentId`. It picks the default cloud environment for cloud sessions that you create from the CLI, and `claude --cloud` is one way of creating such a session.

The value is a string holding an environment ID. IDs that start with `env_` belong to Anthropic-hosted environments, and IDs that start with `ccpool_` belong to self-hosted ones. A self-hosted ID works only in user settings, managed settings, or the `--settings` flag.

By default the key is unset. In that case Claude Code chooses an environment from your list of environments.